Switching platforms doesn't take dynamic workflows out of beta. This Claude Managed Agents feature, in which an agent writes and launches a program that coordinates many other agents, has one status across every platform listed as supporting it. Three are listed: the Claude API itself, Claude Platform on AWS, and Claude Models on Google Cloud (Anthropic managed).